Claude Opus 4.5 and newer, Claude Sonnet 4.5 and newer, Claude Fable 5 and Claude Mythos 5 made up the model list for one particular code execution tool version on June 18, 2026. An application on the Claude API needed at least that version to use programmatic tool calling, and the same version introduced persistence of REPL state. Its identifier was `code_execution_20260120`.